A neuroscientist can name every protein in the pathway that he studies, yet he cannot describe how the pathway behaves from one moment to the next. He suspects that the gap hides a good project.

Intuition Pump #4, "Static vs. Dynamic Understanding," names this gap. It is an ideation prompt in the scientific-problem-selection skill of Anthropic's Bio-Research plugin, and it holds that we understand biological "parts lists" but rarely understand dynamic processes. Its key insight is that most observations come in single-timepoint, single-perturbation format, although biological systems are dynamic. It compares them to humans flowing through Grand Central Station or money moving through financial systems. The prompt for the user reads: "What dynamic process in your field do we observe as static snapshots? How might you capture the full temporal or spatial dynamics?"